**Sorting visiting companies into groups**

Mei coordinates events for a trade association. Many companies have been browsing its site, and she wants to group likely exhibitors together, label them, and clear away last year's groupings.

The Leadfeeder connector for Claude covers this with seven list and tag tools, a tool being a named action that the connector offers. Four concern lists: `create_list` and `delete_list` make and remove one, while `add_company_to_lists` and `add_contact_to_lists` fill lists with companies or contacts. Three concern tags: `create_tag`, `delete_tag` and `assign_tags_to_company`. Leadfeeder's listing says that users can build and tag lists in plain language, so Mei does not have to type these names. She signs in with her own Leadfeeder account and asks for a list of likely exhibitors, with a tag on each company.